**I can't find a "keep alive" or "extend retention" endpoint for sessions. What do people call instead?**

Use the ordinary update session request and change nothing in it. On a self-hosted Claude Managed Agents server, such a request resets the session's idle time when an administrator sends it. Send one to each session that is idle or `paused`. With the Python SDK, where `session` is a session you listed:

```python
client.beta.sessions.update(session.id)
```

If the agent is paused, two timing rules apply. Wait until its status is `paused`, not `pausing`, and send the requests just before you unpause. Otherwise, a session past its idle limit can lose `/workspace` soon after the unpause.